**Decision guide: prompt evaluation, RAG or Claude features?**

Three modules of "Claude on Google Cloud", the Claude Academy course on using Claude through Google Cloud's Vertex AI, answer quite different needs. Match your question to the module below.

**You want to test a prompt.** Choose "Prompt evaluation". An eval is an evaluation of a prompt, and the module walks through a typical eval workflow, generating test datasets and running the eval. Grading gets two lessons, one for each approach: "Model based grading" and "Code based grading".

**You want to build retrieval.** Choose "Retrieval Augmented Generation", abbreviated RAG in the lesson titles. It starts from text chunking strategies and text embeddings, presents the full RAG flow, and then implements that flow. The later lessons cover BM25 lexical search, a multi-index RAG pipeline, reranking results and contextual retrieval.

**You want to learn a particular capability of Claude.** Choose "Features of Claude". Its topics are extended thinking, image support, citations and prompt caching. Caching takes three lessons: "Prompt caching", "Rules of prompt caching" and "Prompt caching in action".

Two topics are easy to look for in the wrong place:

| Topic | Module that teaches it |
|---|---|
| Citations | Features of Claude, not Retrieval Augmented Generation |
| Prompt caching | Features of Claude, not Prompt evaluation |
| Reranking results | Retrieval Augmented Generation |
| Generating test datasets | Prompt evaluation |

In course order, prompt evaluation is the second module, RAG the fifth and Features of Claude the sixth.